Ahmed runs a small design studio and gave one of his Claude Desktop connections the friendly label `client files v2.0`. It works in the desktop app, yet when he copies his setup into Claude Code with `claude mcp add-from-claude-desktop`, that one entry is rejected.

The two products follow different naming rules for MCP servers. Claude Desktop accepts characters such as spaces and periods in a server name. `claude mcp` accepts only letters, numbers, hyphens, and underscores, so Ahmed's label fails on both its spaces and its period. This name check is the most common reason the import skips a server.

It isn't the only possible reason. A server can also be skipped because its configuration fails validation or because the organization's MCP policy blocks it. The text after the server name in the "Could not import" line states which reason applies.